**Q: I'm picking a Claude model for our pipeline. Can't I just sort the price list by cost per million tokens and take the cheapest one that seems OK?**

Per-token price is the wrong yardstick. Compare Claude models on cost per completed task, meaning total spend divided by the number of tasks that actually succeeded. Failed attempts are billed like successful ones, so a cheap model that fails often can cost more per useful result than its token price suggests.

Run every candidate on your own traffic and price each one this way. Include a stronger model at a lower effort setting in the lineup, since effort controls how much work the model puts into a request, and that combination can land close to a cheaper model's cost per completed task.